**Custom commands and phone calls in Zoom Video SDK Windows samples**

Sixty messages per second is the figure given for custom command messaging in the Zoom plugin's guide to the Zoom Video SDK samples on Windows, written there as "60 msgs/sec". The sample that sends and receives such commands is VSDK_CommandChannel. For telephone access over the PSTN there are two further examples: dialing in by phone is shown in VSDK_CallIn, and dialing out to a phone is shown in VSDK_Callout. All three are filed under Communication.